Claude Corps is an Anthropic program that is placing 1,000 early-career fellows in at least 400 US nonprofits, where they build with Claude alongside the host teams. Hosts include food banks, art museums, and veteran support organizations. On October 26, 2026, Anthropic said it planned to extend Claude Corps through a partnership with Taproot, which would match nonprofits with experienced pro bono consultants for shorter, project-based work.